During a migration, a company on Claude Platform might need to move one of its customers to a different `uprof_` ID. If that end customer gets zero data retention (ZDR), the new ID shouldn't appear on requests until its profile carries the ZDR eligibility mark. A second swap within the same 30-day period is to be avoided, and ideally no swap happens at all. These limits apply to replacing an end customer's user profile.